# Troubleshooting: the Design or Slides card or command is missing

**Applies to:** Design and Slides (beta) in Claude Desktop for Claude for Government, the feature that has Claude make designs and slide decks.

**Symptom:** After you click **Artifacts** in the sidebar, **Make something new** has no **Design** or **Slides** card for opening a blank design or deck. Or `/design` or `/slides` isn't offered in a message box.

**Is the app new enough?** Design and Slides require Claude Desktop 6.6395.0 or later.

**Is the type turned on?** Both types are off until administrators enable them, and you see the card and the command only for an enabled type. Design and Slides are separate settings, so one can be on while the other is off. To enable one, a tenant administrator or organization owner opens **Settings > Config** in the admin portal, expands **Design** or **Slides** under **Product availability > Artifact types**, turns on the switch, and clicks **Save changes**.

**Have you restarted?** A saved change reaches you when you restart Claude Desktop.

**Was it enabled for one group only?** Administrators can turn a switch on for some members rather than everyone. Ask whether the group that received it includes you.

**Where are you typing the command?** The message box on the home screen accepts `/design` and `/slides` followed by what you want. Using them in an open chat, an open task, or a project's page takes Claude Desktop 7.37095.0 or later. On an earlier version, start from the home screen or the **Artifacts** page.